A volunteer contributor has changed how the Python SDK's packaging fetches the command-line tool, and she wants to see the whole release chain work before opening a pull request. She is on a train with no reliable connection, and she would rather not download anything anyway.

The anthropics/claude-agent-sdk-python repository has a skill for this, named `verify`, at `.claude/skills/verify/SKILL.md`. It describes how to drive the repository's build and release scripts end-to-end without touching the network. Its stated purpose is verifying changes to four files:

- `scripts/download_cli.py`
- `scripts/build_wheel.py`
- `scripts/update_cli_version.py`
- `scripts/_cli_version_validation.py`

If her change touches any of these, she follows the skill's method: copy the scripts into a temporary sandbox, replace tools such as `curl` and `bash` with stubs, and run the scripts there.